# Configuration review: two managed MCP server entries for Claude Desktop

A colleague drafted two remote entries on the **Connectors** page of the Enterprise Admin Console and asked for a review after both failed to sign in from Claude Desktop. The relevant fields are summarized here.

```text
Entry 1: Box
  OAuth:                 Bring your own client
  Client ID:             filled in
  Client secret:         empty
  Authorization server:  empty

Entry 2: internal server that signs in with Microsoft Entra ID
  OAuth:                 Bring your own client
  Client ID:             filled in
  Result:                AADSTS9010010 in the browser
```

**Comment on entry 1.** **Bring your own client** is the correct setting, but the entry is incomplete. Box, like Google Cloud, needs a client that you register and also that client's secret. An entry that has only a **Client ID** for such a provider gets through the browser step and then fails, and `main.log` on the device records the token endpoint's error, for example `client_secret is missing`. Supply the secret through **Client secret** or **Client secret helper script**, and fill in **Authorization server**.

**Comment on entry 2.** The error concerns the OAuth `resource` parameter. Its value is the URL that the MCP server publishes about itself, which Claude Desktop passes along during sign-in. Microsoft Entra ID accepts a `resource` only when it is an Application ID URI of the API whose scopes are being requested, and it answers with `AADSTS9010010` otherwise. The code can show up in the browser or in `main.log`. Choose one of two changes:

- In Microsoft Entra ID, register the server's published URL as an Application ID URI.
- On the entry, set **Omit resource parameter** to **On**.